Claude's Rate Limits API, part of the Admin API, applies workspace rate limit changes with a delay. After `POST /v1/organizations/workspaces/{workspace_id}/rate_limits/{rate_limit_id}` sets or clears an override, the change takes effect within about an hour. In the meantime, the previous values continue to limit the workspace's requests, even though the update's response already shows the new overrides. Setting workspace rate limits this way isn't available on Claude Platform on AWS.